**What an MCP client may conclude from a cursor value**

A pagination loop that stops as soon as the returned token is `""` ends too early under Model Context Protocol (MCP) specification version 2026-07-28. Clients may ask one question of the token, namely whether a non-null value was supplied, and must base no other decision on its contents. Since `""` is non-null, it is a valid cursor, and an empty `nextCursor` MUST NOT be read as the end of the list.